**Q: When did the Ruby SDK get a consistent way to tell API errors apart? And wasn't there something about more detail on why a response stopped?**

Both changes reached the Anthropic Ruby SDK on consecutive days. Version 1.26.0, released on 2026-03-31, added a `.type` field to `APIStatusError` for uniform error identification. Version 1.27.0, released on 2026-04-01, added structured `stop_details` to message responses. The two live in different places: `.type` is on the error class, and `stop_details` is on the message response. Ruby code that reads `.type` from an `APIStatusError` needs 1.26.0 or later, and code that reads structured `stop_details` from a message needs 1.27.0 or later.